**Q: What does the `betas` list on `anthropic_beta_workspace` do, and what should I do if one of the values in it stops working?**

In the Anthropic Terraform provider, the `betas` argument of `anthropic_beta_workspace` is a list of strings sent in the `anthropic-beta` header. These values go out in addition to the provider's own `betas`; they don't replace them. A typical entry looks like this:

```terraform
betas = ["efs-2026-10-01"]
```

A change to this list alone updates the resource in place. If the API stops accepting one of the values, correct the list in your configuration and then run:

```
terraform apply -refresh=false
```